An admin console for a fleet-maintenance company shows a "run it anyway" button beside every action its agent attempted. Pressing it on a blocked command returns HTTP 400 each time, and the developer suspects a malformed request.

The request shape is not the problem. In Claude Managed Agents, tool-use events carry `evaluated_permission`, the outcome of the permission check: `"allow"`, `"ask"` or `"deny"`. A `user.tool_confirmation` event, which approves or rejects a paused call, is accepted only for an event marked `"ask"`. For any other value it is rejected with a 400.

That rule covers calls the server denied under `auto`, the permission policy in which the server evaluates each call. A client has no way to override those denials. The console should show approval buttons only when `evaluated_permission` is `"ask"`. Where a person should decide on each of a tool's calls, that tool needs the `always_ask` policy.